**With a huge window available on the Claude API, shouldn't I just load in every file I have? More information can only help, right?**

Not automatically. A larger context window (the text the model can reference while responding) does let Claude handle longer and more complex prompts. But as the token count grows, accuracy and recall degrade. This effect is called context rot.

That means having room for a file is not enough reason to include it. Choosing what goes into context is just as important as how much space is available. If your question concerns three files out of several hundred, curate the request around those three instead of treating a 1M-token window as space that needs filling.